Rebuilding `report.html` for a committed Claude app eval normally depends on the claude-api skill, which supplies the builder. A user who wants the eval fully self-contained can have a copy of the builder stored in the committed eval directory. The small choice is a dependency-free 15 KB file, `shared/evals/report/build-report-lite.mjs`. The larger one, around 1 MB, is the full viewer's `{build-report.mjs,lib/}`, and `/claude-api build-eval` proposes it solely in cases where it is present on disk.